**Where `Cloud sessions are disabled by your organization's policy.` appears**

`Cloud sessions are disabled by your organization's policy.` is Claude Code's denial when an organization's `allow_remote_sessions` policy is off. It shows up in two situations: creating a cloud session from the terminal, and submitting a command that needs cloud sessions, for example `/teleport`, `/remote-env`, or `/web-setup`. Before v2.1.268, submitting one of those commands returned `Unknown command` in place of the policy message.